**Q: We already have an organization on Claude Platform on AWS. Could it hold the user profiles for our Amazon Bedrock traffic, and is there a catch?**

It can. User profiles, which attribute requests to end customers, are usually created in a Claude API organization when you use Amazon Bedrock, but an organization on Claude Platform on AWS is an allowed substitute. The same option exists for Claude Models on Google Cloud (Google managed).

The catch is visibility: user profiles on Claude Platform on AWS don't always report restrictions or bans. Weigh that before linking AWS accounts, since you can't unlink one yourself. And if you also serve end customers on the Claude API, create every profile in the organization that serves them there.